A property management firm has agents in self-hosted Claude Managed Agents that call a maintenance MCP server. A billing MCP server is coming next, and the administrator plans to save effort by placing it in the Keycloak realm that already exists.

That plan is unsafe. Keycloak doesn't check the `resource` in a workload authorization grant, the grant that the deployment signs, so the realm boundary has to do that job. A realm that accepts these grants serves only one deployment's agents and one MCP server with one tenant. In a shared realm, one MCP server can get a token that another accepts.

The billing server therefore gets a realm of its own, with the realm setup steps done again for it. A second deployment would also need a separate realm.